nCino Mortgage Admin MCP lists tools beyond those for loan officers, team members, partners and state licenses. The Claude marketplace page for this plugin, which manages nCino Mortgage users and org structure from Claude, also shows two tools named for organizations, one named for the user's own company and one named for a job:

```
ncino_mortgage_create_organization
ncino_mortgage_get_organization
ncino_mortgage_get_my_company
ncino_mortgage_get_job
```